A test in a C# construction-estimate app checks that a misspelled login name produces a friendly error. It wraps client creation in a `try` block and expects an exception there. Since the move to the `Anthropic` package 13.0.0, the test fails because creation succeeds, and estimators only hit the problem when they ask Claude for a summary.

The C# SDK v13, which uses Claude API version `2026-10-21`, looks for an environment credential when the client is first used. If no credential is passed in code and lookup reaches an `ANTHROPIC_PROFILE` naming a profile that doesn't exist, the exception comes from the first request instead of the `AnthropicClient` constructor.

Move the error handling, and the test's expectation, to the first request. `ANTHROPIC_PROFILE` is third in the lookup order, after `ANTHROPIC_API_KEY` and `ANTHROPIC_AUTH_TOKEN`, so the test environment should leave those two unset.